**Is a model migration a separate project from hill-climbing? I always thought the eval loop was just for prompt tuning on a fixed model.**

Migration fits inside the loop. When the `/claude-api hillclimb` workflow asks what to optimize for a Claude-powered app, one of its four options is to move to another model and recover the headline metric on it. The headline metric is the eval's main score, so the rounds of running the eval, reading failures and editing the app aim at bringing that score back on the new model. The other three options are raising the score, cutting cost per request and cutting latency. As with any goal, picking migration sets the target each round works toward, the metric for stopping, and the guardrails on the remaining recorded metrics.